Step 4c of `tres-erp-rule-suggestions`, a skill in the TRES Finance plugin for Claude Code, has Claude ask the user how gain/loss and fee accounts should be scoped. The gain/loss options depend on the cost basis mode. In `by_asset` mode (inventory tracked per asset), gain/loss can be global or per asset group. In `by_wallet` mode (inventory tracked per wallet), it is per wallet or per wallet group. For fees, Claude asks whether the organization wants one generic fee account or one account per chain.